The outage or incident template of the `/draft-response` skill, part of Anthropic's customer-support plugin, organizes its core information under four bold labels. They cover a non-technical explanation, the effect on this particular customer, the current status, and the estimated time of resolution (ETA), which is either a specific time or a promise of regular updates:

```
**What happened:** [Clear, non-technical explanation]
**Impact:** [How it affects them specifically]
**Status:** [Current status — investigating / identified / fixing / resolved]
**ETA for resolution:** [Specific time if known, or "we'll update every X hours"]
```